A backend engineer at a software vendor wonders whether the people asking for help on the site and the staff helping them sign in differently, and whether she must write two token formats.

In the Zoom Cobrowse SDK, both customers and agents authenticate with JSON Web Tokens (JWTs). The get-started guide in the Zoom plugin for Claude says every JWT has the same header:

```json
{
  "alg": "HS256",
  "typ": "JWT"
}
```

The payload differs by role: `role_type` is 1 for a customer and 2 for an agent. The guide's agent example reads:

```json
{
  "user_id": "user2_agent",
  "app_key": "YOUR_SDK_KEY",
  "role_type": 2,
  "user_name": "agent",
  "exp": 1723103759,
  "iat": 1723102859
}
```

The customer example has the same fields, with `"role_type": 1`, `"user_id": "user1_customer"` and `"user_name": "customer"`. She can reuse one header and vary the payload by role.